What fast mode offers is speed: with it, Claude Fable 5.2 (`claude-fable-5-2`) delivers its output faster in Messages API requests. The trade-off is price, since fast mode is billed at premium pricing. For reference, the base price of Claude Fable 5.2 is $8 per million input tokens and $40 per million output tokens, and its comparative latency within the current lineup is rated Moderate.